**Q: We just folded our first subagent into the main agent using Anthropic's single-agent-loop-kit. Is there something we should do now, or do we wait until the end?**

Don't wait. The kit's Step 5, Upkeep (`skill/steps/05-upkeep.md` in the anthropics/single-agent-loop-kit repository), is meant to be run right after the first fold, meaning the first time a subagent becomes a skill and tools in the main agent. You then run through it again on two occasions: whenever the plan is finished, and whenever the model changes. The step describes the habits a single agent needs in order to stay good when many teams are adding to it, including trimming the system prompt, tending the skill library and settling ownership.